Claude Fable 5.2 and Claude Mythos 5.2 (limited availability) share the same prompt caching prices on the Claude API: $8 base input, $10 for 5-minute cache writes, $16 for 1-hour cache writes and $0.20 for cache hits, each per million tokens. In that same order, Claude Sonnet 5.6 costs $2, $2.50, $4 and $0.10. Claude Opus 5 costs $5, $6.25, $10 and $0.50, and Claude Haiku 4.5 costs $1, $1.25, $2 and $0.10.